**Q: Which features help with context limits?**

Claude Academy's AI Capabilities and Limitations course names five: memory features, compaction, projects or workspaces, larger context windows, and multi-agent workflows. They all address the same limitation. An AI model can attend only to what is inside its context window, a fixed-size workspace, and that limit behaves like a cliff: things work until they don't, and the failure mode is silent truncation that you won't always be warned about. These features exist to push that cliff further out. See which ones your tool offers. If it has memory or project features, for instance, you can set one up with your style guide or constraints and compare the effort and quality against a run with no context.